**Matching a Go tool's name to the one the agent knows**

A bike-share operator's Claude Managed Agents agent was created with a custom tool called `find_dock`. In the Go service that should execute it, the developer labelled the implementation `dock_search` and wonders whether the difference matters.

It does. The Go SDK's session tool runner, which runs allowed custom tool calls and sends their results, takes its tools in the `Tools` field of `anthropic.SessionToolRunnerOptions`. That field is a `[]anthropic.BetaTool`. Each entry is built with `toolrunner.NewBetaToolFromJSONSchema` and must be named as it is named on the agent, so the implementation has to be called `find_dock`.

```go
runner := client.Beta.Sessions.Events.NewToolRunner(runCtx, session.ID, anthropic.SessionToolRunnerOptions{
    // findDock: from toolrunner.NewBetaToolFromJSONSchema, named "find_dock"
    Tools: []anthropic.BetaTool{findDock},
})
defer runner.Close()
```

The runner works beside the service's own event loop, which handles confirmations and the agent's messages.